**@mail.anthropic.com and missing Claude Console login emails**

@mail.anthropic.com is the sender domain to look for when a Claude Console login email you requested hasn't arrived. The troubleshooting steps are:

- Check your spam and junk folders for emails from @mail.anthropic.com.
- Check your server's quarantined emails.
- Whitelist @mail.anthropic.com in your email settings.
- Try logging in again after a few minutes.

Users with business, government, or .edu email may also need help from their IT department.